**Q: If a Claude API call is dragging, can I fire off a duplicate and take whichever returns first? One of these flows sends customer emails.**

That pattern is called a hedged request: you start a second attempt when a deadline passes and keep whichever attempt finishes first. It is a lever for bounding the slowest tasks.

Use it only for operations that are safe to run twice. A flow that sends an email fails that test if both attempts can trigger the send, because the customer could get two messages. A task that only drafts the text, with nothing sent, is a better candidate. Each task that reaches the deadline also pays for a second attempt, less if the slower one is cancelled.